Claude Cowork at Cyera is connected to 40 tools, among them Slack, Salesforce, Asana, Google Drive and Notion. The cybersecurity company also built its own MCP (Model Context Protocol) servers for it. Anthropic's case study describes the result as making one agent the front door to company systems. Its count of the homegrown servers is not consistent: the summary says seven, while a Cyera executive quoted in the same study says "we have built four or five homegrown MCP servers."